**Discord Messages Skills by Automations.app: An Overview**

Discord Messages Skills by Automations.app is a plugin listed in the Claude marketplace. It is a collection of writing skills that Automations.app developed independently for use with Discord. The listing states plainly that the plugin is "Not affiliated with, sponsored by, or endorsed by Discord," so it should not be mistaken for an official Discord product.

Fifteen skills make up the plugin, and the listing describes all of them as instruction-only. They cover the drafting of channel messages, announcements, replies, forum posts, event reminders and community notices. The plugin makes no connection to an account and sends nothing, so its work ends with the written text.

Two of the skills illustrate the range of writing it handles. `discord-announcement-writing` produces community announcements, release notes, product updates and important notices. According to its description, it builds these from verified availability, impact and reader instructions.

`discord-channel-thread-replies` works at the scale of a conversation. Its output is concise: replies that fit the surrounding discussion, thread starters, Q&A prompts, and redirects that steer a topic elsewhere. Its description sets two conditions on these drafts, namely that context is preserved and that unwanted pings are avoided.

A community manager with a product update to share would therefore reach for the announcement skill, while one answering a member inside an existing thread would use the reply skill.